**Tool and MCP error codes in token counting**

`available_tools_limit_exceeded`, `tool_name_conflict`, `tool_reference_unresolved` and `mcp_server_name_invalid` are error codes that the Claude API's beta `POST /v1/messages/count_tokens` endpoint returns with HTTP status 400. A fifth code in the same area, `organization_mcp_servers_disabled`, is returned with HTTP status 403. The endpoint accepts both `tools` and `mcp_servers` in its body, and it reports these codes in `error.details.error_code`.